**Should I retry a resume that failed on a worktree check?**

*My TypeScript Agent SDK job resumes sessions that use worktrees. I see `worktree_resume_refused` on some and `worktree_unverified` on others.*

The answer depends on which value you got in `startup_failure_reason`, the result field (Agent SDK v0.3.274 or later) that says why Claude Code refused to start.

`worktree_unverified` means the session's worktree couldn't be verified right now, and retrying may succeed.

`worktree_resume_refused` means the session's worktree failed its safety checks, or the resume was launched from inside the worktree. Read the result's `errors` array before running it again, because it says whether the same resume, run a second time, continues without the worktree. If your job depends on the worktree, check that message before any automatic retry.